**Two families of batch types in the Claude Go SDK**

The Message Batches API runs Messages API requests asynchronously, and the Claude Go SDK exposes it twice. Ordinary batches use `client.Messages.Batches`. A batch that depends on a beta feature uses `client.Beta.Messages.Batches`, and with that change of service every batch type is replaced by its twin, whose name begins with `Beta`.

| Role | Standard type | Beta twin |
|---|---|---|
| Parameters for creating a batch | `MessageBatchNewParams` | `BetaMessageBatchNewParams` |
| One request in the batch | `MessageBatchNewParamsRequest` | `BetaMessageBatchNewParamsRequest` |
| That request's `Params` | `MessageBatchNewParamsRequestParams` | `BetaMessageBatchNewParamsRequestParams` |
| Parameters for fetching a batch | `MessageBatchGetParams` | `BetaMessageBatchGetParams` |
| Parameters for reading results | `MessageBatchResultsParams` | `BetaMessageBatchResultsParams` |
| A successful result | `MessageBatchSucceededResult` | `BetaMessageBatchSucceededResult` |

The substitution reaches down into the conversation itself. In a standard batch, the `Messages` field of a request holds `MessageParam` values. In `BetaMessageBatchNewParamsRequestParams`, `Messages` holds `BetaMessageParam` values, so any helper function that builds conversations for standard batches needs a beta counterpart.

The top-level creation struct, `BetaMessageBatchNewParams`, carries a field named `Betas`. This is where the batch names the beta features that it wants. The field is a slice of `anthropic.AnthropicBeta`, and each element is a beta identifier:

```go
params := anthropic.BetaMessageBatchNewParams{
    Betas: []anthropic.AnthropicBeta{"output-300k-2026-03-24"},
    // the batch's requests are BetaMessageBatchNewParamsRequest values
}
```

The identifier in this example lifts the `max_tokens` cap for batches to 300,000 on supported models, a group that leaves out Claude Opus 5.6 and Claude Sonnet 5.6.